Live artifacts, meaning interactive pages that Claude created, remain after Claude Desktop on third-party (3P) automatically deletes the idle task that they came from, including a home-screen conversation that counts as a task. What goes is the task itself, its outputs, and its copies of attachments. Only the user can clear designs and decks that came from a task, a home-screen task conversation, or a Code session. The idle period for deleting tasks comes from `taskSessionRetentionDays`.